A startup's finance lead is reviewing an investor deck that quotes two kinds of growth: how much revenue rose since last year, and the average annual pace over several years. She wants to recompute both and keeps mixing up the methods.

Each has its own formula in `calculation-standards.md`, the verification reference in the pitch-deck skill of the Pitch Agent plugin in Anthropic's anthropics/financial-services repository. Year-over-year (YoY) growth compares two adjacent years, with the prior year as the denominator:

```
YoY Growth = (Current Year - Prior Year) ÷ Prior Year × 100
```

The compound annual growth rate (CAGR) can be derived from the two endpoints, where n is the number of years between them:

```
CAGR = (End Value ÷ Start Value)^(1/n) - 1
```

The first formula returns a percentage directly because of the × 100, while the second returns a decimal.